A nightly job gathers tide tables with `claude-fable-5` and a browser. After a refactor it reuses a browser object that an earlier step had already closed, and the process dies with an exception the developer expected the agent loop to absorb.

The exception is `ToolsetUsageError`, from the SDK browser toolset (beta, Python and TypeScript). Unlike `ToolError`, it gives Claude nothing to read and stops the run. The SDK raises it in four cases:

- a configuration error
- a misuse of the SDK during a call
- a call after `close`, as in this job
- any exception from the driver's state report method, `_browser_state` (TypeScript: `browserState`)

The tool runner doesn't catch it, and neither does `tool_result` (TypeScript: `toolResult`), which hand-written loops use to answer calls. It travels up to their caller, so the job's own code is where to catch and log it.